A cutover to a new organization is the planning model for moving from an existing Anthropic organization to Claude Platform on AWS, the Anthropic-operated Claude API billed through AWS Marketplace. The work has four parts:

1. Create the new organization first by signing up through the AWS Console.
2. Recreate access and configuration in it.
3. Update your integration.
4. Shift traffic on a schedule you choose.

Claude Enterprise (claude.ai) organizations behave differently, so this sequence doesn't describe how they migrate.